The constant `0.000004` in a Claude API cost calculation stands for dollars per input token. Multiplied by 1,000 tokens it gives $0.004, and multiplied by one million tokens it gives $4. That $4 per 1M tokens is the input price of `claude-opus-5-6`, so the constant belongs in estimates for that model and covers input only. The TypeScript SDK code below applies it to a token count.

```typescript
const countResponse = await client.messages.countTokens({
  model: "claude-opus-5-6",
  messages: messages,
  system: system,
});

console.log(countResponse.input_tokens * 0.000004); // dollars of input for claude-opus-5-6
```